Yuki is building a mock server so that her team's frontend can be developed offline. One button removes an agent session on Amazon Bedrock, and she needs a realistic success reply to hard-code.

For the beta Delete Session (Amazon Bedrock) endpoint of the Claude API, `DELETE /anthropic/v1/sessions/{session_id}`, a successful request returns HTTP 200 with a body such as:

```json
{
  "id": "sesn_011CZkZAtmR3yMPDzynEDxu7",
  "session_id": "sesn_011CZkZAtmR3yMPDzynEDxu7",
  "type": "session_deleted"
}
```

This body is a `BetaManagedAgentsDeletedSession` object, confirming that the Managed Agents session was permanently deleted. In the example, `id` and `session_id` carry the same value, which begins with `sesn_`. Yuki includes both in her mock but has the frontend read `session_id`, because `id` is deprecated.